An analyst in a university's research office was asked for a summary of the institution's publishing before a board meeting: how much it produced, how much was openly available, where it was strongest and whom it worked with.

With the OpenAlex connector for Claude, which draws on the OpenAlex index of scholarly research, this profile comes from one call. The connector can profile the output of an institution, a funder or a topic. The profile covers volume by year and type, open-access share, the share in the top 10% most cited, strongest fields, and top collaborating countries and institutions. The analyst can ask Claude to profile her university and receive these measures together. The same kind of request works for a funder or a research topic.